**So I've got a friend I want to let use my bot through the Telegram plugin for Claude Code, and apparently I need some number for them? Neither of us has a clue where Telegram shows that.**

The number is their numeric Telegram user ID, and you may not have to look it up. If your friend DMs the bot and you approve the pairing code with `/telegram:access pair <code>`, the plugin captures the ID automatically.

To find it by hand, use @userinfobot on Telegram. Your friend can message @userinfobot, which replies with their ID. Alternatively, you can forward any message they have sent you to @userinfobot. With the ID in hand, `/telegram:access allow <id>` adds them to the allowlist directly.